Reasoning built up while a conversation ran on Claude Haiku 4.5 survives when that conversation continues on Claude Haiku 5.5. This matters for Claude API applications in which a router picks the model, or a fallback hands a conversation to another model, in the middle of an exchange. In those designs, the request to the new model should carry the entire conversation history. Sending the full history is the guidance for any such move between models, known as a model switch.